A Claude API 400 that reads `tool_choice: type "tool" and "any" are not supported for this model.` means the request tried to compel a tool call on a model that refuses this. The affected models are Claude Sonnet 5.5 and 5.6, Claude Opus 5.5 and 5.6, Claude Mythos 5.1 and 5.2, and Claude Fable 5.1 and 5.2. The cause is one of the two forced-tool-use settings, `tool_choice` `{"type": "tool", "name": ...}` or `{"type": "any"}`.